Every morning, a property manager opens her inbox and scans for messages from tenants reporting leaks. Some days she checks too late. She wants something that reacts the moment such a message lands, without her watching.

The email-agent demo in Anthropic's claude-agent-sdk-demos repository has a feature for this: listeners. A listener is an event-driven script. It monitors for a specific event, such as an incoming email, and executes custom logic when its conditions are met. Each one is a TypeScript file that exports a configuration naming the event and a handler function holding the logic.

Her listener watches the `email_received` event and acts only when the subject mentions a leak:

```typescript
export async function handler(email: Email, context: ListenerContext): Promise<void> {
  if (!email.subject.toLowerCase().includes("leak")) return;
  await context.notify(`Leak report: ${email.subject}`, { priority: "high" });
}
```

Messages that fail the condition are left alone.